**How to Set Up the Scholar Gateway Connector in Claude**

Scholar Gateway by Wiley (Beta) is a remote connector for Claude, meaning a link between Claude and an outside service. Once it is set up, it supplies authenticated access to the most relevant snippets of scientific research papers for use inside Claude. Setup begins with a subscription check, followed by the steps for your role.

**First, check your Wiley subscription**

Access depends on your standing with Wiley:

- If you already subscribe to Wiley journals, you need to upgrade that subscription after a trial period to allow AI access.
- If you are new to Wiley, you need to subscribe, subject to a trial period.

**If you own a Claude Team or Enterprise organization**

1. Go to Admin settings > Connectors.
2. Click "Browse connectors".
3. Click "Scholar Gateway".
4. Click "Add to your team".

**If you are an individual Claude user**

1. Go to Settings > Connectors.
2. Click "Connect".
3. Follow the instructions to authenticate with your Wiley account.

The two procedures start in different menus. Organization owners on Team and Enterprise plans work in Admin settings, and their procedure ends with adding Scholar Gateway to the team. Individual users work in their own Settings, and their procedure ends with authenticating through a Wiley account. Wiley's MCP Server Documentation has more detail on access and on the technical side of the integration.